To save disk space, a developer at a language-practice chatbot company is trimming log fields. The chatbot runs for many corporate clients, and the ID that comes back with each Claude response looks like an easy field to drop, since nothing reads it today.

That field should stay if the company offers Enterprise Frontier Safeguards (EFS). For every response with a message ID in the `msg_...` form, the platform logs that ID together with the user profile ID, which is the customer identifier sent in the `anthropic-user-profile-id` header. A log row needs both values:

```
msg_...    <user profile ID sent with the request>
```

The pair can help the platform work out later which customer a Safety Case or an Access Transparency record belongs to. Sampling only some responses falls short, because the practice covers each response that has such an ID.